Check 6 (Scope boundary) of the code-modernization plugin's modernize-preflight command tests whether `legacy/$system`, the folder holding the legacy code, is the whole system or one directory in a larger repository, such as a monorepo module, one solution folder, or a subsystem sharing includes with siblings. It resolves any symlink, then looks for a repository, solution or reactor root above the folder and for manifests or includes inside it that reach outside. When the system is a standalone repository, one line saying so completes the check.